Prompt suggestions appear as buttons over the input box and disappear once a new turn begins. The drawing is done by hooking `ui.render` on `AbovePrompt`, and the hiding is done by hooking `turn.start`. This pair of hooks belongs to next-steps, a function-hooks plugin in the anthropics/claude-plugins-community repository that offers up to three next prompts after each turn.